Six questions shape how a proposed feature is assessed for Anthropic's computer use quickstart. Does it avoid promoting a product or service? Does it keep third-party dependencies to a minimum? Does it apply to a wide audience of developers? What is the user experience? Is it easy to use as a reference implementation? Does it follow the coding standards? A GitHub issue is the place to discuss a feature idea or to ask what the policy means. The maintainers list these criteria in the Computer Use Demo's `CONTRIBUTING.md` in `anthropics/claude-quickstarts`.